**Artifact links in a Claude data export**

An artifact link in a Claude data export opens only for someone signed in with an active Claude account that has access to the artifact. The link won't open if the artifact is no longer available. To keep a personal copy, the user opens the artifact and then exports or downloads it, if that option is available.